Kenji produces a podcast and runs his video bot on a rented Linux server with no screen or desktop attached. The bot joins, but there is no audio.

The Zoom plugin's Video SDK session-join example addresses missing audio on headless Linux by recommending a virtual audio speaker, set on the session context (the `ZoomVideoSDKSessionContext` object configured before `joinSession` is called):

```cpp
session_context.virtualAudioSpeaker = new VirtualSpeaker();
```

One condition applies. In the example's `main.cpp` this line is commented out, with a note to uncomment it only if a `VirtualSpeaker` class has been implemented. Kenji has to write that class first, then enable the line and rebuild the bot.